An agent that works in the latest company reports, competitive intelligence, or industry research is what Anthropic filed under "productivity." Having Claude consult the newest API documentation, GitHub releases, and technology updates is what it filed under "developer tools." These two categories appeared in the use cases Anthropic published on May 7, 2025 for web search on the Anthropic API.